Surveyors paste all sorts of links into a mapping firm's assistant. Two kinds keep failing: old `ftp://` addresses for elevation data, and map viewer links with long strings of coordinates and layer settings.

The web fetch tool in the Claude API places two requirements on the address itself. It must be a well-formed HTTP or HTTPS URL, and it can be at most 250 characters long. A malformed URL or a non-HTTP(S) scheme returns the `invalid_tool_input` error code, which explains the FTP links. A URL beyond the maximum length returns `url_too_long`, which explains the map viewer links.

Both codes arrive inside a 200 response, in a `web_fetch_tool_result` block. The app can catch them earlier with a plain Python check and ask the surveyor for a different link:

```python
def looks_fetchable(url):
    return url.startswith(("http://", "https://")) and len(url) <= 250
```